# Worked example: an order-processing tool in Rust

A developer builds a command-line program on the Anthropic Rust SDK (beta). In each snippet, `params` is a request built for that step with `MessageCreateParams::builder()`.

**Extracting data.** The program needs orders as Rust values, so it uses structured outputs. With the `schemars` Cargo feature enabled, `parse()` has Claude answer in JSON matching the type and deserializes that JSON.

```rust
#[derive(serde::Deserialize, schemars::JsonSchema)]
struct Order {
    product: String,
    /// Unit price in dollars
    price: f64,
}

let reply = client.messages().parse::<Order>(params).await?;
let Order { product, price } = reply.parsed_output?;
```

**Showing a summary live.** Text should appear while it's written, so this step streams, printing every text delta and then the token count.

```rust
let mut stream = client.messages().create_stream(params).accumulate().await?;
while let Some(event) = stream.try_next().await? {
    if let Some(text) = event.text_delta() {
        print!("{text}");
    }
}
let message = stream.final_message().await?;
println!("\n{} output tokens", message.usage.output_tokens);
```

A summary with `.max_tokens(64_000)` has to be streamed anyway, since the SDK errors on unstreamed replies with a large limit. Without live output, the loop can be removed and `final_message()` awaited directly.

**Sending a confirmation note.** This step raises its retry limit with `client.messages().create(params).max_retries(5).await`. A client-wide setting would look like `ClientBuilder::from_env().max_retries(0).build()?`, which disables retries. The step also matches `CallError::Decode(error)`, returned when a response doesn't fit its type, and calls `error.unvalidated::<Message>()` to log `message.id()?` if the `Option` is `Some`.

**Submitting bulk work.** For `client.messages().batches().create()`, the SDK retries only after a 429 or a failure to connect, which avoids duplicate batches.